**Q: My plugins stopped working and `/plugin` says `Claude Code refuses the marketplace name "<name>"`. Is it safe to just remove the marketplace?**

Removal is what the message asks for, but it has side effects. The message means that a registered plugin marketplace stopped loading because its name imitates an official one. Both `claude plugin list` and `/plugin` report it in Claude Code v2.1.282 or later. Removing the marketplace also uninstalls its plugins and deletes their data, options, and secrets where Claude Code can, so note anything you'll need first. When a settings file declares the marketplace inline, the message tells you to rename its entry before removing the old name.